**Stop sequences**

Stop sequences are a list of strings that force Claude to end its response immediately. As taught in the Claude with Amazon Bedrock course on Claude Academy, the moment Claude generates any string on the list, it stops and returns whatever it has generated so far. The stop sequence itself is not included in the response. This helps when output should be truncated at a particular point or when Claude should not continue past a certain marker.